An `Accepted` Model Context Protocol (MCP) proposal cannot be marked `Final` while its reference implementations are unfinished. Progress on those implementations has to be visible in pull requests or issues linked to the SEP, and the sponsor (the Core Maintainer or Maintainer championing it) follows that progress and ensures that the work is complete first. The requirement is part of SEP-1850, "PR-Based SEP Workflow", accepted on 2025-11-28.